**When attaching a customer's bucket affects delivery elsewhere**

Whether Transcripts and Safety Cases reach your organization's buckets, your own included, can change when a customer's bucket is attached. Because of this, a conversation with your Anthropic account team should come first. Have it ahead of either action, attaching the customer's bucket or registering their encryption key. This guidance applies on Claude Platform for the duration of the Enterprise Frontier Safeguards (EFS) beta.